`WM_MOUSEMOVE`, `WM_MOUSEENTER`, `WM_MOUSELEAVE`, `WM_LBUTTONDOWN`, `WM_LBUTTONUP`, `WM_RBUTTONUP`, `WM_LBUTTONDBLCLK` and `WM_KEYDOWN` are the input messages that the Zoom Meeting SDK for Windows forwards to an app in Custom UI mode. They are intercepted first by the window procedure of the SDK's video child window, and the SDK then passes them back to the app through callbacks, since the app's parent window would otherwise never see them.